Building typed entries for a Claude API Message Batch (a group of asynchronously processed requests) in Python takes imports from two modules of the Anthropic SDK. The wrapper for a batch entry comes from `anthropic.types.messages.batch_create_params` and is called `Request`. The parameter type placed in its `params` comes from `anthropic.types.message_create_params` and is called `MessageCreateParamsNonStreaming`.

```python
from anthropic.types.messages.batch_create_params import Request
from anthropic.types.message_create_params import MessageCreateParamsNonStreaming

entry = Request(
    custom_id="request-2",
    params=MessageCreateParamsNonStreaming(
        model="claude-opus-5-6",
        max_tokens=16000,
        messages=[{"role": "user", "content": "Explain quantum computing basics"}]
    )
)
```